`Authorization: Bearer` is the HTTP header that carries an OAuth token to the Claude API; the `x-api-key` header is not the place for one. Converting a raw curl or httpx script from an API key to an OAuth token, such as one from the `ant` CLI, is thus a header change and not merely a key swap.

```sh
-H "Authorization: Bearer $(ant auth print-credentials --access-token)"
```